Retirement status for Claude Sonnet 4.5 splits along platform lines. On Anthropic-operated platforms, the model is retired. Partner-operated platforms set their own retirement schedules, so Anthropic's status does not settle the question there. Anthropic's Model deprecations page lists the retirement date and the recommended replacement. Claude Sonnet 4.5 is one of two models with context awareness, the ability to track remaining context window space; Claude Haiku 4.5 is the other.